A mobile game studio's server programmer wants his project to use a library's code as it stands on GitHub rather than the published package. He isn't sure whether that means copying files by hand.

No copying is needed for the Anthropic SDK for TypeScript, which is normally installed with `npm install @anthropic-ai/sdk`. The CONTRIBUTING.md of anthropics/anthropic-sdk-typescript offers two ways to use the repository from source: install it from git, or link to a cloned repository. Installing via git takes one command:

```sh
$ npm install git+ssh://git@github.com:anthropics/anthropic-sdk-typescript.git
```

The alternative is to clone the repository and link that local copy into his project, which the guide shows with both yarn and pnpm. Since he only wants to use the code and has no local copy, he runs the git install command.